An error raised while a Claude Platform on AWS SDK client is being built, before any request has gone out, is what absent configuration produces. The two values to look for are the region (`AWS_REGION`) and the `workspace_id` (`ANTHROPIC_AWS_WORKSPACE_ID`), and lacking either one makes construction throw. The `ant` CLI is different: it has no client to construct and doesn't throw on a missing workspace ID, so its setup is confirmed with `ant auth status`.